anthropics/cwc-long-running-agents is organized so that each of its harness primitives stands alone, with no dependency on the others. A developer can read a file, see how the mechanism works, and copy only what fits. Alternatively, all the examples can be installed into a project at once as a starting point:

```bash
cp -r claude-code-config/.claude /path/to/your/project/
chmod +x /path/to/your/project/.claude/hooks/*.sh
```

The examples still need adapting to the project before anyone relies on them.